An alert bot at a furniture-rental startup tags failures by cause before posting them to the team chat. Luis Moreno gave it a simple rule: any Claude API message that begins with "Unexpected value(s)" gets the label "typo." One morning it labels a failure that way, yet the name in the code matches the feature's documentation letter for letter.

The rule covers only half of the cases. The `anthropic-beta` header turns on experimental Claude API features, known as betas, and the `400` message "Unexpected value(s) ... for the `anthropic-beta` header" has two possible causes. Either the beta name is invalid, or the beta exists and the calling organization doesn't have access to it.

Luis changes the label to "invalid name or no access." The person on duty first compares the name with the documented one, and if it matches exactly, looks at the organization's access instead.